The `Pending` status on a new Claude Enterprise MCP tunnel pod is about room in the cluster. A Helm rollout adds a pod, so check that the cluster has space for it. When a new pod shows a status that has no fix of its own, run the command below, correct what it names, and then apply the change:

```bash
kubectl -n mcp-tunnel describe pod <pod>
```